# Canvas API and Raw Data Pipe Compared

The Zoom Video SDK on Windows offers an SDK-rendered path, the Canvas API, and a self-rendered path, the Raw Data Pipe, which delivers frames to the application for conversion and drawing. The partner-built Zoom plugin in Anthropic's knowledge-work-plugins repository compares them in its Windows Video SDK guide:

| Aspect | Canvas API | Raw Data Pipe |
|---|---|---|
| Complexity | 3 lines of code | 50+ lines of code |
| Performance | Hardware-accelerated | CPU-bound |
| Quality | Professional | Depends on implementation |
| Frame access | No | Yes (YUV420) |
| Custom effects | No | Yes |
| AI processing | No | Yes |
| Recording | No | Yes |
| Recommended for | Standard apps | Advanced processing |

The first three rows favor the Canvas API. The guide's performance notes add that this path has zero CPU overhead for rendering, that the SDK handles all optimization, and that the video scales automatically when the window is resized.

The four capability rows all go to the Raw Data Pipe. Frame access, custom effects, AI processing and recording are unavailable through the Canvas API, while the pipe provides each of them and supplies its frames in YUV420.

Against those capabilities the guide sets four disadvantages of the Raw Data Pipe. It is CPU intensive, since converting YUV can cause frame drops. It is prone to artifacts, since manual rendering may show tearing. It is complex, with more code to maintain. Its performance is also slower than that of the Canvas API.